Someone at a museum's collections team attached a config file to a public bug report. It held one credential for the connection between Claude and the catalog servers. The engineer confirms that no machine, admin login, or API key was involved.

The museum runs a research preview MCP tunnel in Claude Enterprise whose page says "Use connect tokens for this tunnel," and the pasted value is a connect token. For a tunnel with that banner or a **Beta token**, this is the "anything else" case: what leaked is not the Beta token, a Tunnels API key, a cluster, a host, or an Owner's account.

The team first checks whether a compromise case applies, and follows the compromised MCP tunnel procedure if one does. Otherwise it uses the standard leaked-token steps, beginning with an Owner selecting **Revoke** in the token's three-dot menu. Each cluster or host using a revoked connect token disconnects until it gets a new one.